Before a live walkthrough of a car-dealership inventory assistant, its developer wants that one run served by US inference and wants to print confirmation in the console. With Claude Managed Agents (beta) and the Python SDK, the session is created with an overrides object whose `model` includes `inference_geo`, the field that pins the geography serving the session's model requests:

```python
session = client.beta.sessions.create(
    agent={
        "type": "agent_with_overrides",
        "id": agent.id,
        "model": {"id": "claude-opus-5-6", "inference_geo": "us"},
    },
    environment_id=environment.id,
)
print(f"Inference geo: {session.agent.model.inference_geo}")
```

The model `id`, `claude-opus-5-6`, appears alongside the pin because the override takes the place of the agent's whole `model` object. The create response echoes the pin at `session.agent.model.inference_geo`. The value is validated against the workspace's `allowed_inference_geos` when the session is created. On Amazon Bedrock, session code like this may need changes.